Whether a part will bend or break under a load is something Claude 3D Builds (beta; Pro, Max, and Ultra plans) can estimate when asked in the chat. The check is called a stress test. Its limits matter: parts are evaluated singly, while joints, tipping, and sudden impacts are left out, and infill (the solidity of a print's interior) may not be fully reflected. Passing is no guarantee against failure, and any object whose failure could injure someone needs review by a qualified person.